**Files and memory calls from restricted sandbox code**

Code that stores or retrieves data through the Claude API meets several restrictions when it runs in a `limited` cloud sandbox of Claude Managed Agents (beta, header `managed-agents-2026-04-01`). The responses differ in how much they explain.

Memory errors are the most explicit. Requests about memory stores, memories or memory versions can fail with either of two 403 messages. When the API key belongs to another organization, the message starts with `This credential's organization is not allowed from this sandbox or network.` Other memory requests that make a change get a message that starts with `Requests sent from a sandbox with restricted network access are not allowed to create, change or delete memory stores or memories.`

A more general message covers the remaining restricted calls that fail with 403, meaning those without their own vault or memory wording. It reads `Access restricted by network policy. Contact IT Administrator.`

File transfers explain the least. An upload or download can return 404 with a message that gives no cause, which is easy to mistake for a file that doesn't exist. Before searching for the file, find out which organization owns the key. If it is another organization, the call has to be made from outside the sandbox.

Relocating the call is also the remedy for the 403 messages above, which appear even when the key is valid. They originate in the Claude API, so extending the environment's `allowed_hosts` list does not resolve them. That list is named `allowedHosts` in the Java and PHP SDKs and `AllowedHosts` in the C# and Go SDKs.